A command-line helper for a bike shop's mechanics sends repair questions to Claude from Java. The request succeeds, but the developer has a response object in hand and wants only the words of the answer in the terminal.

In the Anthropic Java SDK, a `Message` response carries its content as a series of content blocks, and text is one kind of block. To print the answer, stream the blocks and keep the text ones:

```java
Message response = client.messages().create(params);
response.content().stream()
    .flatMap(block -> block.text().stream())
    .forEach(textBlock -> System.out.println(textBlock.text()));
```

Here `client` is an `AnthropicClient`, `params` is a `MessageCreateParams`, and `Message` is imported from `com.anthropic.models.messages`. The `flatMap` step with `block.text().stream()` lets only text blocks through, and `textBlock.text()` returns the wording that gets printed for each one.